Anyone looking for Anthropic's channel plugins in the anthropics/claude-plugins-official GitHub repository should open `/external_plugins`, not `/plugins`. Four channel plugins are kept there next to older third-party plugins. Three of them are named Discord, iMessage and Telegram, and the fourth is fakechat, a simple browser UI for testing the channel contract with a Claude Code session.